`Bun.serve` in the example TypeScript webhook channel for Claude Code (research preview) binds to hostname `127.0.0.1` on port 8788, though any open port works. The binding blocks other machines. A web page on the same machine can still reach the port, so the handler returns 403 when `Host` isn't `localhost` or `127.0.0.1`, which stops DNS rebinding, or when an `Origin` header is present. Non-POST requests get 405.

```ts
Bun.serve({
  port: 8788,
  hostname: '127.0.0.1',
  async fetch(req) {
    const local = /^(localhost|127\.0\.0\.1)(:\d+)?$/i.test(req.headers.get('host') ?? '')
    if (!local || req.headers.has('origin')) return new Response('forbidden', { status: 403 })
    if (req.method !== 'POST') return new Response('POST only', { status: 405 })
    // forward the body to Claude here
    return new Response('ok')
  },
})
```